Millions in preventable costs, plus burned-out staff who could be spending their time on more valuable work, is what Anthropic says manual data handoffs add up to over thousands of financial transactions. The reasoning is that every time a person moves data from one system to another, the process takes hours longer, errors enter, and employees and customers alike become frustrated. The example used to make this point is a commercial loan application, and it comes from Anthropic's financial services guide to building autonomous AI agents.